**Q: I'm new to this and have lost track of which skills I have in Claude. Is there one place to see them all and switch some off?**

Yes, all of them are in your skills list. It shows:

- Anthropic skills, which Anthropic creates, tests, and maintains
- Custom skills you've uploaded
- When each skill was enabled or uploaded
- A brief description of what each skill does

Each skill has a switch next to it that toggles it on or off. A disabled skill isn't available to Claude, so Claude won't use it until you toggle it back on. Skills are available on Free, Pro, Max, Ultra, Team, and Enterprise plans and require code execution to be enabled.